**API zero data retention setting**

The API zero data retention setting is one of the settings in the Claude Compliance API's effective organization settings response that report a compliance arrangement with Anthropic. It is reported for Claude Console organizations. The response comes from `GET /v1/compliance/organizations/{organization_id}/settings`, and the setting indicates whether the arrangement is in place at the organization level.